**Post-incident review: a cost spreadsheet with one cache rate for every model**

*What happened.* A support-tools team compared Claude API costs across several Claude models. Their spreadsheet priced every prompt caching read, meaning input served from a previously cached prompt, at 10% of the base input price. The Claude Opus 5.5 row therefore showed $0.40 per million tokens (MTok), which was double the real figure. A nightly summarization job was also entered at standard rates although it ran on the Message Batches API.

*Cause.* The cache read price differs by model, so a single percentage cannot be copied down a column. On Claude Opus 5.5 a read costs 5% of the $4 input price, or $0.20 / MTok. On Claude Fable 5.2 the rate is 2.5% of base input. The batch error came from overlooking the 50% discount that Batch API requests receive on input and output.

*Correction.* The nightly job uses 10 million input tokens and 1 million output tokens on Claude Opus 5.5. At $4 and $20 per MTok that is $40 plus $20, or $60, and the batch discount brings it to $30.

*Follow-up actions.*

1. Fill each spreadsheet row from the full price list at https://platform.claude.com/docs/en/about-claude/pricing. Both missing inputs, the prompt caching rates and the batch discounts, are published there.
2. Link the two neighboring pages under `platform.claude.com/docs/en/about-claude/` from the spreadsheet header. "Model IDs and versioning" explains IDs, aliases and pinned snapshots. "Model deprecations" gives lifecycle status and retirement commitments.
3. Add a Claude Opus 5.6 row, because Claude Opus 5.5 is a legacy model and Anthropic suggests considering a migration to Claude Opus 5.6.